**Q: Which skill actually builds the slide when I run `/one-pager`, and does it ask me anything first?**

In Anthropic's Investment Banking plugin, from the anthropics/financial-services repository, the `/one-pager` command hands profile creation to the `strip-profile` skill, loaded like this:

```
skill: "strip-profile"
```

A strip profile here is the one-page company summary used in pitch books and deal materials. Before the research and slide-building begin, the command has Claude clarify requirements in two ways. It confirms the single-slide (one-pager) format, and it asks you about any specific focus areas for the profile. Researching the company's data and creating the slide come after that clarification.